A high school history teacher has finished the term and wants his exam-prep workspace out of the way. He may teach the same unit next year, so he has started copying chats into a document before removing it.

He can skip the copying. Classic projects in Claude can be archived, which suits a finished project that might be needed again. Deleting is the wrong tool here, because it permanently removes the project together with its chats, files and instructions. To archive, he opens the project, clicks the three dots ("..." button) in the upper right corner, and confirms. The archived project moves to the bottom of his main projects list, its conversations stay accessible, and unarchiving restores it exactly as it was. Archiving keeps any members and sharing permissions in place, so it does not revoke anyone's access.